**The Analytics page in Claude for Government**

Organization owners in Claude for Government use the Analytics page of the organization admin portal to answer two questions: how is the organization using Claude, and how fast is it consuming credits? The page reports requests, tokens, spend, active users, top users and the credit balance over time, and it can save that data as CSV files for reporting.

The usage numbers come from the same metering that enforces each user's spend limits. Times on the **Overview** tab follow the time zone of the browser in which the page is open.

Seat tiers come in two kinds, and outside the **Breakdown** tab (a beta feature) the page covers one kind at a time. The two views are named **Anthropic-managed tiers** and **Self-managed tiers**. Spend figures and the credit panel belong to **Self-managed tiers** alone.

Two parts of the page treat time differently:

- **Active users** works with fixed periods. It counts distinct people as daily, weekly and monthly active users. A person is active in a period if Claude answered them at least once during it.
- Everything under the **Usage** divider follows a time window that the owner picks, as short as **24 hours** or as long as **90 days**. The figures there are requests, input tokens and output tokens, with estimated spend added in the self-managed view.

An owner who wants to know how many different people Claude answered therefore reads **Active users**, while one who wants the volume of requests and tokens over a chosen stretch of time sets the window and reads below the **Usage** divider.